A developer reviewing how Claude builds Word reports notices that the script has no setup step at the top and wonders whether a package installation was forgotten. It was not. Anthropic's docx skill tells Claude that the `docx` npm package, the JavaScript library it uses for creating new Word documents, is preinstalled. The instruction is not to run `npm install` first, but to write the script and load the library directly:

```js
require('docx')
```

Installation is a fallback with one condition attached. Only if that `require` call fails should Claude run:

```bash
npm install docx
```

So under the skill's instructions, a script that goes straight to `require('docx')` is behaving as intended, and an install command appears only after a failed load.